**After I hand a technical problem to engineering, who looks after the customer? And do I just wait to hear back?**

You still look after the customer, and you should not wait. According to the customer-escalation skill in Anthropic's customer-support plugin, support keeps ownership of the customer relationship even after the technical issue has been escalated. The skill also says to follow up proactively instead of waiting for the receiving team to come to you. It supplies a schedule by severity for those internal check-ins: every 2 hours for Critical issues, every 4 hours for High, and daily for Medium. Customers should get updates even when there is no new information.